Halfway through a long run, a bookkeeping product's reconciliation agent started repeating itself, and the on-call developer has been scrolling through dumped JSON logs to find out which tool it kept calling and when the loop began.

The session viewer in the Claude Console is the place to look. It was redesigned on August 19, 2026, with three parts: a timeline minimap, a transcript grouped by model request, and an Inspector panel. The Inspector covers session details and cost, raw events, per-tool statistics, mounted resources, and per-thread activity.

For this incident, the developer opens the session, uses the minimap and the grouped transcript to locate the model request where the repetition starts, and checks per-tool statistics to identify the overused tool. Raw events give the underlying detail, and mounted resources show what the session had attached.